**Q: Command to launch the MCP Inspector for a Python server?**

Run `mcp dev` followed by your server file. For a server saved as `mcp_server.py`:

```
mcp dev mcp_server.py
```

Activate your project's Python environment before you run it. The activation command depends on the project, so check the project's README for the exact one. The MCP Inspector is the browser-based testing tool built into the Python MCP SDK (MCP stands for Model Context Protocol), and it also needs Node.js 22.19 or later. When the command succeeds, it prints a local URL starting with `http://127.0.0.1:6274`, which is where the inspector's interface lives.